**Q: I'm kicking off a fresh Salesforce build and I'll need scratch orgs along the way. What in the Salesforce Development plugin for Claude Code handles that, and can it start the project too?**

Two skills split the work. `dx-project-create` scaffolds a new Salesforce DX project from any template: standard, empty, analytics, agent, or a React/Angular UI-bundle app. It also sets the project up end-to-end, which includes relocating the session and connecting an org.

For org operations, the Salesforce Development plugin has `dx-org-manage`. That skill creates scratch orgs; lists, displays, resumes and deletes them; creates org snapshots; and opens orgs in the browser. Its description stresses that it executes these operations.